The MCP Server Evaluation Guide in the mcp-builder skill of Anthropic's anthropics/skills repository says evaluation questions should mostly reflect real human use cases, meaning the kinds of information retrieval tasks that humans assisted by an LLM would care about. It also allows questions to require dozens of tool calls. The guide gives two reasons for that length: it challenges LLMs with limited context, and it encourages MCP server tools to reduce the information they return.